An accountant is checking an Australian supplier for a client. She has the business's name on one invoice and a number on another, and she wants to find the organisation and obtain an extract of its record from within Claude.

The InfoTrack plugin, listed in the Claude marketplace for Australian legal, property and compliance searches, has five organisation tools with the `asic_mcp__` prefix:

```
asic_mcp__lookup_organisation_name
asic_mcp__lookup_organisation_number
asic_mcp__order_organisation_extract
asic_mcp__order_organisation_relational_extract
asic_mcp__fetch_organisation_extract_order
```

The names fall into three groups. Two are lookups, one by organisation name and one by organisation number, which match the two details that the accountant holds. Two place orders, for an organisation extract and for an organisation relational extract. The fifth fetches an organisation extract order.